**Where the money goes when you host agents yourself**

Priya runs a three-person startup that drafts grant applications with an agent built on the Claude Agent SDK. She has spent a week trimming her containers and comparing hosting vendors, yet her monthly spending has barely moved.

She is optimizing the smaller bill. In a self-hosted Agent SDK deployment, Anthropic token cost typically dominates container infrastructure cost by an order of magnitude or more. A minimally provisioned container runs roughly $0.05 per hour, while a single long agent session can spend dollars in tokens.

Priya should turn her attention from the servers to the sessions. The Agent SDK's cost tracking provides per-session token accounting, which shows what each drafting session consumes. The $0.05 figure is a rough number for a minimal container, and the ratio describes the typical case.